Whenever a podcast network retitles a show, its tooling deletes the show's Claude Enterprise team, builds a new one under the new title and re-adds the producers. The producers then complain about missing access.

Deleting a group strips its members of the attached roles' permissions, and a newly created group has no roles. The Admin API can rename the existing group instead. In Python:

```python
client = anthropic.Anthropic()

group = client.beta.organization.rbac_groups.update(
    "rbac_group_01UvWxYzAbCdEfGhIjKlMn", name="Evening Science Hour"
)

print(f"name: {group.name}")
```

The group ID comes first and the new `name` is a keyword argument. The Enterprise Admin API key must carry `write:rbac_groups`. `name` is the only field that `update` can change. If the show's group was provisioned by an identity provider, making it a `scim` group, the rename is refused with a 400.